`prompt_id`, `id` and `case_id` are interchangeable spellings of the case id in `results.jsonl`, as far as the built-in adapter of Claude Platform's hillclimb eval reporting is concerned. The adapter is the component that reads a run directory and produces `state.json` for the report renderer. Its `adapter.load()` function is forgiving about on-disk input and takes any one of these three keys as the identifier of a case.